**I redeemed a fallback credit and was still billed for input and output. Where's the credit line?**

There's a misunderstanding about scope here. Fallback credit (beta on the Claude Messages API, header `fallback-credit-2026-07-01`) covers only what the first model read from its prompt cache. The refusal itself and the retry's other tokens are billed as usual.

You see the credit as a change of category in the retry's `usage`. Each model has its own cache, so a retry on another model would normally write the conversation again and count it under `cache_creation_input_tokens`. Once the token is redeemed, the credited tokens move out of that field and into `cache_read_input_tokens`. Cache writes cost more than reads, and that difference is your saving; the read price depends on the model.